A screen share at a restaurant-supply wholesaler showed the shipping carrier's API key to a room of outside vendors. It is the key that Claude uses from Slack to look up deliveries, and the developer's first move is to remove it from Claude's side.

That covers half of the problem. The key is a credential in a Claude Tag Bundle, which holds credentials for outside services. Deleting it through the Claude Tag API (beta, Claude Enterprise organizations only) ends the access that it gave Claude within about a minute. The secret itself still works at the carrier, so anyone who copied it can keep using it until it is revoked there too.

The developer therefore does both: deletes the credential, which needs the `write:claude_tag` scope, and revokes the key at the carrier. The deletion can't be undone, and a read-only credential is deleted in claude.ai instead.